Eleven sign-off events for a single security control sit in a chess website's event store, and the developer's loop compares all eleven with today's result, producing ten false mismatches.

The Security posture check in the Compliance API uses one activity per control. First the set-aside rules remove what cannot be compared. Then the job groups the organization's remaining stored attestation (sign-off) activities by security control and takes the newest by `created_at`. Each control ends up with one activity or none.

That activity and the control's entry in the endpoint's response fit exactly one of the 17 rows in the decision table, and the verdict is Match, Expected, or Look into. A `null` `state` is read as `in_force`. The final row catches any other combination as a Look into, flagged for review once when the next run that reads the organization shows it again.